**We haven't adopted `auto` at all. Do our events still say anything about permissions?**

They do. Claude Managed Agents (beta) records a tool call's permission check whichever policy applies: `always_allow`, `always_ask`, or `auto`. The record appears on `agent.tool_use`, `agent.mcp_tool_use`, and `agent.custom_tool_use` events in two fields. `evaluated_permission` holds the outcome (`"allow"`, `"ask"`, or `"deny"`), and `evaluation` is an object whose `type` names the policy behind it. A call paused under `always_ask`, for example, carries:

```json
{"evaluated_permission": "ask", "evaluation": {"type": "always_ask"}}
```

Amazon Bedrock has an exception. There, an `agent.custom_tool_use` event includes `evaluated_permission` only if one of the agent's custom tools sets a `permission_policy`. On any platform, `evaluation` is missing from calls to tools not enabled in the session and from events recorded before the field was introduced.